While moving secrets between deployments, an operator at a podcast-editing startup carried over the mail login name but forgot its password. His self-hosted Managed Agents server, which sends risk detection emails about high-risk agent sessions, now logs a settings error.

The `mail.username` setting and the `CMA_MAIL__PASSWORD` environment variable go together, and each half missing has its own message:

- `mail.username is set and the mail password is not`: set `CMA_MAIL__PASSWORD`, or remove `mail.username`.
- `the CMA_MAIL__PASSWORD environment variable is set and mail.username is not`: set `mail.username`, or remove the variable.

His case is the first one, so he supplies the password through `CMA_MAIL__PASSWORD` and restarts the server. Both messages show up in the server log and in the output of the `check-mail` command.